**Sign-in callback rejected because of its referrer**

During browser sign-in to a bootstrap server (an organization's HTTPS endpoint for per-user configuration), Claude Desktop accepts the authorization URL's host as the referrer of the callback. When a callback is refused over its referrer, open the app log, where the refused host is named. Allowing it takes one change: put that hostname in a space-separated list of extra accepted referrers. The list is `additionalRedirectReferrerHosts`, an attribute of the `bootstrapOidc` key available from version 1.10628.0.